**Q: A coworker told me CodeRabbit's Claude integration made code delivery something like 86% faster. Did they get that number right?**

They did. Anthropic's case study on CodeRabbit, an AI code review platform that uses Claude, reports 86% faster code delivery and describes the change as going from days to hours. The same case study gives a second headline result: code review issues were reduced by over 60%. Its summary banner shows that figure as a "60% reduction in code review issues," while the list of results says "over 60%." Both numbers are claims made in the case study about CodeRabbit's results with Claude, so cite them that way.